**Q: If Zoom's OpenAPI specs are outdated, what should I use?**

Zoom Rivet. The OpenAPI reference in the partner-built Zoom plugin, part of the anthropics/knowledge-work-plugins repository, says that Zoom recommends Rivet instead of the outdated OpenAPI specs. Rivet is Zoom's official API client library, so rather than generating a client yourself from a deprecated Swagger file, you install a ready-made package and call the Zoom API through it. The package name on npm is `@zoom/rivet`, and the install command is:

```bash
npm install @zoom/rivet
```

The plugin's reference links the library's repository at https://github.com/zoom/rivet-javascript under the name "Zoom Rivet (Official SDK)".